Channels, analytics and billing invoices each have one tool among those Claude can use with a merchant's ShipBob account:

```
channels-get-channel
ask-analytics
billing-get-invoices
```

These three sit beside the tool groups for inventory, orders and products, whose names begin with `inventory-`, `orders-` and `products-`. The full set comes with the ShipBob connector, which is listed in the Claude marketplace and included for every ShipBob merchant.